`GH_TOKEN` and `gh auth setup-git` set up git credentials on GitHub Actions so that Claude Code plugins can be installed from a private repository. Any CI/CD environment needs a git credential helper configured before such an install. Export a token that can read the marketplace repository, then run the setup command:

```bash
export GH_TOKEN=<token>
gh auth setup-git
```

The default workflow token reaches only the workflow's own repository. A private marketplace in another repository requires a personal access token or an app token.